SemVer (semantic versioning) is the convention that the Anthropic Go SDK, the Go library for the Claude API, generally follows. There are two exceptions in which a backward-incompatible change may ship as a minor version. The first covers changes to library internals that are technically public but were not intended or documented for external use. The second covers changes that aren't expected to impact the vast majority of users in practice.